Two parents with a dog and a seven-year-old are looking for a rental in an American city. They want a place under a set monthly price, close enough that the drive to work stays short, near good schools, and willing to accept their dog. Narrowing a search on that many points at once is what the Zillow plugin for Claude is built to do. According to its listing in the Claude marketplace, the plugin searches millions of U.S. homes and rentals and offers filters for price, home type, commute time, schools, pets and amenities. The family's four requirements map to the price, commute time, schools and pets filters. The listing describes coverage of U.S. properties, so it suits a move within the United States.